A busy hardware store rings up about 2,300 transactions in a month. Its bookkeeper worries that an automated month-end review might see only part of them and miss errors in the rest.

The limit behind that worry is stated in the month-end-prep skill of Anthropic's small-business plugin: according to its QuickBooks reference, the QuickBooks API returns a maximum of 1,000 rows per request. For businesses with high transaction volumes, the skill tells Claude to paginate, meaning to fetch the data in successive batches, using the `startPosition` and `maxResults` parameters. It asks for batches of 500 rows, which stays safely under the 1,000-row limit.

For the hardware store, one request could not return the whole month. At 500 rows per batch, 2,300 transactions take five requests: four full batches and a final one of 300 rows.